**The key isn't allowed to touch this resource**

A Claude API key can be sent with a request for a resource that it has no permission to use. The organization's access and workspace settings, both visible in the Claude Console, are what to check. If the refusal occurs in Claude Code or the Claude Agent SDK, ask whether the conversation being continued came from a different organization, since that can be refused too. The status to expect is 403, which the Claude API pairs with `permission_error`.